Office manager Ingrid reorders supplies through an assistant backed by a Model Context Protocol (MCP) server. The form opens blank every time, and she retypes 50 units and unticked gift wrap although those answers rarely change. She asks the server's developer for help.

The fix lies in the `requestedSchema` of form mode elicitation, the MCP mechanism for collecting structured answers through the client. Every property type allowed there (string, number, boolean, and single-select or multi-select enum) supports an optional `default` value as a sensible starting point.

```json
{
  "type": "object",
  "properties": {
    "units": { "type": "integer", "default": 50 },
    "giftWrap": { "type": "boolean", "default": false }
  }
}
```

Clients that support defaults SHOULD pre-populate the form fields with these values, so what Ingrid sees depends on her client. In any case the client MUST let her review and modify her responses before sending.